Claude Startups had a full cohort as of October 13, 2026, according to an update that Anthropic added to the Claude changelog on that date. The update reads: "Our current cohort is now full, and we're not accepting new applications right now." It was attached to the October 6, 2026 entry that announced expanded member benefits for the program.